Four edits bring Agent Skills code in line with the responses that the Claude API returns without the `skills-2025-10-02` beta header. Saved version values in epoch microseconds, such as `"1759178010641129"`, give way to the version's `id` or to `latest`. A test for whether a Skill is custom looks at `source.type`, since the beta's string form shown here no longer applies:

```json
{"source": "custom"}
```

The pointer to the newest version, `latest_version` under the beta, is read from `latest_version_id`. The Skill's label, formerly `display_title`, is read from `display_name`.